Some developer queries do not make clear which Zoom skill applies. For those low-confidence cases, Claude is told to put one focused question to the developer before it finalizes the route. It might ask whether embedded Zoom meetings are needed or a fully custom video session UI. It might instead ask whether webhook latency is acceptable or persistent low-latency events are required. This guidance sits under "Ambiguity handling" in the Query Routing Playbook of the Zoom plugin in Anthropic's knowledge-work-plugins repository.